Check-ins, insights, lab results, a lab upload link, a Log (a logged entry), a message thread, a profile, a program, clients and health documents are the subjects named by ten tools available in Claude:

```
get_check_ins
get_insights
get_lab_results
get_lab_upload_link
get_log
get_message_thread
get_profile
get_program
list_clients
list_health_documents
```

The set comes from the Levels connector, found at claude.com/marketplace/plugins/levels, which lets people use their Levels health data in a Claude chat.